A finance director at a hotel group has three requests on her desk: show this quarter's earnings next to last quarter's, explain why profit moved, and prepare documents for testing internal controls. The Finance plugin for Claude has one command for each.

```
/income-statement
/variance-analysis
/sox-testing
```

The first, `/income-statement`, generates income statements with period-over-period comparison, which puts the two quarters side by side. The second, `/variance-analysis`, decomposes variances into drivers with waterfall analysis, so the change in profit is broken into its causes. The third, `/sox-testing`, creates SOX compliance testing workpapers. Before any of the three results goes into reporting or filings, the plugin's listing says it should be reviewed by qualified financial professionals.